**Apart from SQL, Explorer, and dashboard tools, what else is in the Allium connector's tool list for Claude?**

Beyond those groups and the documentation and schedule tools, Allium's Claude marketplace listing names five more. Two deal with catalog metrics: `get_catalog_metric` and `list_catalog_metrics`. Another two deal with skills: `get_skill` and `list_skills`. The fifth, `list_compute_profiles`, is the only tool on the list that refers to compute profiles. Catalog metrics and skills follow the same naming pattern, with one get tool and one list tool each.